**Leaving the claude.ai session link out of commits and PRs**

Commits and pull requests produced in Claude Code web sessions or Remote Control sessions can be written without a link to the claude.ai session. The ability to omit that link came with Claude Code 2.1.183, and the setting that controls it is named `attribution.sessionUrl`.